Where does a role description go in Python code that calls the Claude API? The request below asks Claude Opus 5.6 how to sort a list of dictionaries by key and tells it to act as a Python coding assistant.

```python
import anthropic

client = anthropic.Anthropic()

message = client.messages.create(
    model="claude-opus-5-6",
    max_tokens=1024,
    system="You are a helpful coding assistant specializing in Python.",
    messages=[
        {"role": "user", "content": "How do I sort a list of dictionaries by key?"}
    ],
)

print(message.content)
```

The question is a `user` entry in `messages`. The role, which focuses behavior and tone, is passed as a string to the Python SDK's `system` parameter of the Messages API call.